A marketing coordinator is clearing his afternoon task list, and one item reads "get the copied blog post removed." He expects to finish it in a minute and is surprised when Claude stops before writing the final file.

He has reached Step 7 of send mode in the takedown skill, part of the ip-legal plugin in `anthropics/claude-for-legal`. The skill calls this step the "loud gate": a warning shown before delivery, headed "BEFORE THIS TAKEDOWN GOES ANYWHERE."

The gate states that a DMCA takedown is a statement under penalty of perjury. Signing and sending one, it says, "is not a routine administrative step — it is a sworn declaration with specific legal consequences."

The skill tells Claude not to write the final output without the user's explicit engagement with this gate, so he has to respond to it before the notice is written out.